**New to this: can I have libraries installed in my Claude API cloud environment, and is it Python only?**

You can, and six package managers are covered. In the beta Create Environment request (`POST /v1/environments`), a `cloud` config takes a `packages` object whose keys each hold an array of strings: `apt` for Ubuntu/Debian packages, `cargo` for Rust, `gem` for Ruby, `go` for Go, `npm` for Node.js and `pip` for Python. The object's own `type` defaults to `"packages"`, so you may omit it.

One condition applies. If the environment uses `limited` networking, `networking.allow_package_managers` has to be `true` for `packages` to be used.

```json
{
  "type": "cloud",
  "networking": {"type": "limited", "allow_package_managers": true},
  "packages": {"pip": ["pandas", "numpy"]}
}
```